During an on-call shift, Lucia notices that the signing key her service has stored for incoming Claude Platform notifications no longer works. Nobody on her team mentioned changing it.

She can check the Claude Compliance API activity feed for a rotation of the webhook endpoint's signing secret:

```
GET /v1/compliance/activities?activity_types[]=platform_webhook_endpoint_secret_updated
```

A `platform_webhook_endpoint_secret_updated` activity records that an endpoint's signing secret was rotated and that the previous secret was invalidated immediately. The `webhook_endpoint_id` field, a tagged ID such as "wep_01HX...", tells her which endpoint was affected, and the activity also includes an `actor` object. If Lucia finds her endpoint's ID in a recent entry, the secret her service holds may be the old one, which stopped being valid at the moment of rotation.